**Q: After I call `startCloudRecording()` in the Zoom Video SDK for Linux, how does my app find out that recording has really begun?**

The SDK reports it through your delegate, the listener class that receives SDK events. Override `onCloudRecordingStatus`, which receives a `RecordingStatus` and an `IZoomVideoSDKRecordingConsentHandler*`. A status of `Recording_Start` means that recording has started. The Zoom plugin's Video SDK for Linux guide handles it this way:

```cpp
void onCloudRecordingStatus(RecordingStatus status,
                            IZoomVideoSDKRecordingConsentHandler* handler) override {
    if (status == Recording_Start) {
        printf("Recording started\n");
    }
}
```

The example only prints a message when that status arrives and does not use the `handler` argument.